**Getting an intermittent `invalid_request_error` on the follow-up request in my Claude desktop agent. Some turns pass and others don't. Where should I look?**

Count the `tool_use` blocks in the response just before the failing call, then count your `tool_result` blocks. With `computer_toolset_20260801`, Claude can return several `tool_use` blocks in one response, known as a batch action. The Messages API rejects a request that leaves any block of that batch unanswered, and the error is `invalid_request_error`.

An agent loop written to read only the first `tool_use` block fits your symptom: once a batch arrives, its next call fails. Iterate over every block and return one `tool_result` for each, matched by `tool_use_id`, in the next `user` message. Blocks that you skipped after an earlier failure count too, and they are answered with `is_error: true`.